Samir, an accountant, picked a handle on Claude and never turned his page public. He is surprised when a colleague at his firm mentions the handle over lunch, and he wonders whether he flipped a setting by mistake.

He probably didn't. A Claude profile starts private unless its owner makes it public, but there is an exception for organizations. When the owner belongs to a Team or Enterprise organization, people in it may see the owner's username (the unique public @name on Claude), account name, photo, and the artifacts shared there, even if the profile is private. Samir's firm uses a Team organization, which accounts for what his colleague saw.

To confirm the setting, he clicks his initials or name in the lower left corner, then "Profile," and looks for "Private" or "Public," clicking the globe icon first if neither appears. Profiles and usernames are in beta on Ultra plans.